**Q: I changed the Slack manifest in the Daily brief quickstart. Will the "Create the Slack app" link in the README pick that up?**

Not by itself. In the Daily brief quickstart for Claude Managed Agents (anthropics/claude-quickstarts), the "Create the Slack app" link in README.md is the content of `slack/manifest.yaml` in URL-encoded form, so it has to be rebuilt whenever the manifest changes.

After editing the manifest, open README.md and find the HTML comment directly above the link. It contains a one-liner that regenerates the URL. Run it, then paste the output into README.md as the new link.